Pasting a docket or uploading a spreadsheet is enough to start tracking IP deadlines without any connection. The full docket, maintenance fee schedules and incoming correspondence come from an MCP link to an IP management system such as Anaqua, Clarivate IPfolio, AppColl, Patrix, Alt Legal or FoundationIP, which can also be used to pull the portfolio and initialise an empty register. Linking to the USPTO directly by customer number is not currently offered as an MCP and sits on the `CONNECTORS.md` wish list. These are the data options described by the portfolio skill of Anthropic's claude-for-legal ip-legal plugin, which says it works much better connected.